**Q: Someone is breaking the Code of Conduct in an MCP community channel. Who handles that, and is it another wait of several business days?**

It isn't. A Code of Conduct violation in the Model Context Protocol (MCP) project has an immediate response time, unlike technical disagreements, which carry 5 business days. The first escalation is a Community Moderator, the role responsible for Code of Conduct enforcement and incident handling on Discord and GitHub Discussions. The second escalation is a Core Maintainer.

Moderators may warn, mute or temporarily ban users for violations, and they pass serious or complex incidents to Core Maintainers. A moderator who is party to an incident must recuse, and that incident goes directly to Core Maintainers.